A platform engineer is sketching an automated system with several jobs: reading a large inventory, converting code, checking the results and writing a report. He wonders whether one agent should do everything.

Caylent Accelerate, the agentic delivery system that the consultancy Caylent built on the Claude Agent SDK, splits such work up. Each workflow is a pipeline of stages assigned to specialized Claude agents, and each agent is scoped to only the tools it needs. The agents include an inventory parser, a dialect translator, a guardrail validator and a summary generator.

An orchestrator routes work between these agents and selects the model for each task. As Anthropic's case study of Caylent describes it, the orchestrator uses Haiku for high-volume parsing and Sonnet for synthesis and executive output. The model choice is made per task rather than once for the whole workflow.